# Glossary: versioning and lifecycle terms for Managed Agents

These entries cover agent configurations in Claude Managed Agents, which is in beta and needs the `managed-agents-2026-04-01` header. Amazon Bedrock handles some of this differently.

**Agent.** A reusable, versioned configuration of model, system prompt, tools, MCP servers and skills, referenced by ID when a session starts.

**Version history.** The complete record of an agent's versions. The listing is paginated, and the SDK can fetch each page for you, so in Python an ordinary loop reaches every entry. Each entry exposes `version` and an `updated_at` timestamp.

```python
for version in client.beta.agents.versions.list(agent.id):
    print(f"Version {version.version}: {version.updated_at.isoformat()}")
```

**`multiagent` block.** The field that lets an agent hand work to other agents, as subagents or in dynamic workflows, and optionally consult an advisor model.

**Merged update.** How a `multiagent` update is applied when the stored block and the incoming block both have the type `multiagent_20261001`.

**Replacing update.** How a `multiagent` update is applied when the `coordinator` type appears on either side, stored or incoming. The new block takes the place of the old one in full.

**`predefined_agents`.** A list of other agents under `subagents` or `workflows`, spelled `predefinedAgents` in Java and PHP and `PredefinedAgents` in C# and Go. The versions it points to are set when the agent holding the list is created, and again on each update to that agent that includes the list.

**`archived_at`.** The timestamp in the response to an archive request, spelled `archivedAt` in Java and PHP and `ArchivedAt` in C# and Go. Python code can format it with `archived.archived_at.isoformat()`. Archiving is permanent and leaves the agent read-only.